**Where do I find the real reason for an error from Claude's IP allowlist replace call?**

I get a 403, and somewhere in the body it says `ip_allowlist_changes_disabled`. Is my key missing a permission?

**Answer:** Read `error.details.error_code` in the response body. That field holds the specific codes of the Claude API's beta Replace IP Allowlist endpoint (`POST /v1/organizations/ip_allowlist`). The endpoint can return the API's general HTTP errors as well, so your handler should expect those too.

The code you got isn't about your key. `ip_allowlist_changes_disabled` (HTTP 403) means that Anthropic sets this organization's IP allowlist, and only Anthropic support can change it. Take the change you need to Anthropic support.